# Worked example: defining a tool inline with `tool_definition`

A writing application on the Claude beta Messages API wants to introduce a `save_draft` tool partway through a conversation, and the tool is not declared in the request's `tools`. The `inline-tools-2026-09-15` beta covers this case: a `tool_addition` block, the directive that makes a tool available mid-conversation, can carry the definition by value.

```json
{
  "type": "tool_addition",
  "tool": {
    "type": "tool_definition",
    "definition": {
      "name": "save_draft",
      "description": "Saves the complete text of a draft under a title. Always send the whole draft in body, never only the changed paragraphs.",
      "input_schema": {
        "type": "object",
        "properties": {
          "title": {"type": "string"},
          "body": {"type": "string"}
        },
        "required": ["title", "body"]
      },
      "eager_input_streaming": true
    }
  }
}
```

The `definition` is the same object a `tools` entry holds. For a custom tool, only `name` and `input_schema` are required. `save_draft` satisfies the pattern `^[a-zA-Z0-9_-]{1,128}$` and is the name that will appear in `tool_use` blocks.

The description repeats in natural language what matters about `body`. Descriptions should carry as much detail as possible, because knowing what a tool is and how to use it improves how the model performs.

With `eager_input_streaming` true, input parameters stream incrementally as they are generated, and types are inferred on the fly rather than after buffering the full JSON. False would disable streaming for this tool even with the fine-grained-tool-streaming beta active, while null, the default, follows the beta headers.

A separate option, `strict: true`, guarantees schema validation on tool names and inputs. Had the definition been an `mcp_toolset`, the request would also need `mcp-client-2026-09-15` or a later MCP beta.